**Q: Token refresh gave me a new access token, a new refresh token and a new expiry. Which Java classes carry those three into an existing MCP OAuth credential in Managed Agents?**

Two classes made for updates, distinct from the ones used at creation. `BetaManagedAgentsMcpOAuthUpdateParams` sets `accessToken`, `expiresAt` and `refresh`. The `refresh` value is a `BetaManagedAgentsMcpOAuthRefreshUpdateParams`, which sets the new `refreshToken`.

```java
client.beta().vaults().credentials().update(credential.id(),
    CredentialUpdateParams.builder()
        .vaultId(vault.id())
        .auth(BetaManagedAgentsMcpOAuthUpdateParams.builder()
            .accessToken("xoxp-new-...")
            .expiresAt(OffsetDateTime.parse("2026-05-15T00:00:00Z"))
            .refresh(BetaManagedAgentsMcpOAuthRefreshUpdateParams.builder()
                .refreshToken("xoxe-1-new-...")
                .build())
            .build())
        .build());
```

Here `vault` is the Claude Managed Agents vault, the store of MCP server credentials that contains this credential. The call goes through the Java SDK's `client.beta()` namespace.